Thinking that is on by default yet can still be switched off, within an effort limit, is the behavior of Claude Opus 5. A Go request to the Claude API that sets neither thinking nor effort gets adaptive reasoning at effort `high`. Since `high` is also the highest level at which reasoning may be disabled, adding the Anthropic Go SDK's `OfDisabled` variant to such a request is accepted. Raising the effort to `xhigh` or `max` while keeping `OfDisabled` makes Claude Opus 5 return a 400.